**If I put a $20 budget on a scheduled deployment, does it stop once all the runs add up to $20?**

No, the cap is per run. In Claude Managed Agents (beta), a scheduled deployment starts a new session on each trigger, and it copies its cap onto every session it starts. Nothing accumulates across runs: a `"2000"` cap (the amount is in cents) lets each run spend up to about $20 USD, so ten runs could spend about $200.

The `budget` object is optional, can be passed when you create or update the deployment, and has the same shape as a session budget:

```json
{
  "type": "limit",
  "max_list_cost": {"amount": "2000", "currency": "USD"}
}
```